Warehouse pickers scan a shelf, ask a handheld assistant built on Claude where an item belongs, and stand waiting for the reply. The same company also has Claude write an overnight stock summary that nobody reads until morning. An engineer planned to track identical measurements for both.

The two flows call for different choices. An eval runner for a Claude app can log side-channel metrics on each case besides output quality: output length, tool-call count, refusals, hitting `max_tokens`, format adherence, cost and latency. Which of them matter depends on the product flow, and some carry a hard product ceiling, a limit such as "must answer in under 10 s".

So the engineer goes through the list once per flow and asks whether anything has a ceiling. The handheld assistant gets latency, with its ceiling written down. The overnight summary gets cost and output length, since nobody is waiting on it.